An auction house's cataloguers upload consignment spreadsheets to Claude, and a developer hopes to pull the names of rejected files from Claude's audit log. The names are not there.

The house runs file checks, a beta part of Inference hooks (available only to Claude Enterprise organizations), in which its AI security server allows or denies uploads. The Activity Feed gets the same records for files as for requests: one for a denied file, and one for a file that proceeded because no verdict could be obtained. Such a record states that a file was involved and contains no other file data. Denial records do carry identifiers she can join to her own system's records.

Three cases leave nothing in the feed: a file refused for its size, a file refused with no verdict, and a file that proceeds because Anthropic can't read whether the organization may use Inference hooks.